# Decision guide: quick or full setup for the law-student plugin

The law-student plugin in Anthropic's GitHub repository anthropics/claude-for-legal begins with a setup interview, the `cold-start-interview` skill. The student chooses between two versions.

**Choose quick setup when two minutes is what you have.** The 2-minute version captures year in school (1L/2L/3L/bar prep), current classes and the bar exam date if applicable. On this path the skill tells Claude to ask only the basics: who you are, what you are studying, and bar jurisdiction if applicable. Everything else goes into the config with `[DEFAULT]` markers. Claude's closing message is to explain that sensible defaults were used for case-brief format, flashcard style and outlining conventions, and that output that feels off is usually a default to tune.

**Choose full setup when you want output matched to your own classes.** The 15-minute version adds the learning style default (drill-me vs. explain-to-me), weak areas, past materials (outlines, graded essays, old exams), professor exam history from uploads, and flashcard subjects.

**What the choice affects.** Every command in the plugin reads from the configuration that the interview writes. The skill's reasoning is that a generic configuration gives generic output: a default outline format, a default drill intensity, and exam forecasts calibrated to no one's actual classes. More specific answers and more uploaded materials bring the outputs closer to the student's classes.

**The choice is reversible.** A student who started quick can run the whole interview at any time, or repeat a single part of it:

```
/law-student:cold-start-interview --full
/law-student:cold-start-interview --redo <section>
```

The first command upgrades to full setup. The second re-does one named part.